Occasional misses and occasional flags on harmless messages are errors that Anthropic expects from the classifier that screens its agent's outgoing messages for sensitive information. For that reason the checks are paired with user approvals, which are designed to keep the user in control of what gets sent, and Anthropic anticipates continued iteration on the classifier. After a block, the agent may choose to produce a version with the sensitive details removed and present it for the user's approval. This handling belongs to Claude Duet.